# Decision Guide: Archiving a Memory Store

A memory store is a named container for agent memories. The Anthropic Terraform provider (public beta) describes how archiving one works in its documentation for the `anthropic_beta_memory_store` data source. Archiving can't be undone, so these questions belong before the decision.

**Will a new session need the store?** If so, leave it unarchived. An archived store can't be attached to new sessions.

**Will memories be added or changed?** Creating and updating memories both stop once the store is archived.

**Does the store itself still need edits?** Make them first, since an archived store can't be updated.

**Is only reading or cleanup left?** Archiving leaves room for that. The memories can still be read and deleted, their versions can be redacted, and the whole store can be deleted.

## Checking a store's state

The data source exposes `id`, `name`, `description`, `metadata`, `created_at`, `updated_at` and `archived_at` as read-only attributes, where `id` is the `memstore_...` ID. The three timestamps are strings in RFC 3339 format. The direct test is `archived_at`, which holds the time of archiving, or `null` when the store hasn't been archived.

Treat `updated_at` with care when judging whether a store is still in use. It records when the store was last changed, which means an edit to `name`, `description` or `metadata`, or the act of archiving. Changes to the memories inside the store leave it as it was. A store with an old `updated_at` may therefore hold memories that changed recently, and that timestamp alone doesn't show that the store is idle.